Short-lived tokens, cryptographically rooted identity, identity-based isolation, and automated first-pass triage "are now entry requirements, not aspirations," in Anthropic's words. The reason given for this higher minimum is AI-accelerated offense. An organization securing AI agents is expected to have all four controls at the level where it starts, which is the Foundation tier of the three-tier framework in the guide "Zero Trust for AI Agents".